**Design note: conversation storage with message threads (beta)**

*Context.* We are building a chat service with our own agent loop. We chose the Claude Messages API because direct model prompting gives us fine-grained control. Claude Managed Agents, the configurable harness that comes pre-built and runs in managed infrastructure, is the better fit for asynchronous or long-running jobs, which this service does not have.

*Option under review.* A message thread lets the Messages API keep a conversation, so each follow-up request contains only what is new. The feature is in beta.

*Constraints.* A thread is offered on a best-effort basis and does not last long. Two time limits apply:

- We should expect expiry 5 minutes after the most recent response that the API stored.
- Every thread is deleted by the API within 1 hour of its last use.

A user who steps away for ten minutes has passed the 5-minute mark, so we cannot count on the thread for the next message.

*Decision.* Our database stays the record of each conversation and holds it in full. Threads reduce what we send during quick exchanges. Once a thread may have expired, we send the stored history in an ordinary stateless request.

*Data retention status.* Standard Messages API calls that generate Claude responses are eligible for zero data retention (ZDR), with restrictions on Covered Models. That statement is made about standard calls, so this note draws no conclusion from it about threads.